**A flat list that should be a tree**

An internal catalog at a shipping-container manufacturer lists every Claude item as a row in one table: the company account, the staff's claude.ai setup, the API setup, and a workspace named "quotes". The developer who maintains it can't show what contains what.

Claude organizations nest, so the catalog needs levels:

- **Top:** the parent organization, which a company with Claude Enterprise normally has.
- **Middle:** the linked organizations that the parent holds. These can be Claude Enterprise organizations, for using Claude apps such as claude.ai, or Claude Console organizations, for building with the Claude API.
- **Bottom:** workspaces, held by a Claude Console organization. One is the default workspace, and more can be added.

So "quotes" goes under the Claude Console organization, which goes under the parent. The top level should be optional, because a Claude Console organization can stand alone.